**Slightly nervous question: `/claude-api build-eval` asked me to pick extras like refusals and output length. Does that selection feed into how my Claude app gets scored?**

No. Those extras are side-channel metrics, meaning per-case measurements logged next to output quality, and selecting them is only a decision about what to display. The ones you select are stored as `perf_fields` in `_state.json` and become columns in the report's full viewer and in hillclimb's status table. The ones you leave out get no column.

How each output becomes a score or a pass/fail is a separate decision, the grading method. The runner also records `model` and `usage` regardless of your selection. Selecting cost as a column doesn't count as asking for a spend estimate for the eval itself, either.